The built-in /diff in Claude Code is now a mod, according to Anthropic's changelog announcement of mods. A mod is a small TypeScript function that hooks into something Claude Code does and runs before it, after it, or instead of it. Users can turn the /diff mod off, or they can replace it.